**Decision guide: keep, limit, or disable dynamic workflows in self-hosted Claude Managed Agents?**

A self-hosted Claude Managed Agents server ships with dynamic workflows (beta) enabled. With this feature an agent writes a script that starts many other agents, and the server executes it in the background as a workflow run. Three questions tell you whether to change anything.

**Does your organization accept agent-written code that runs outside a sandbox?** The workflow script is the single piece of agent-written code that executes within the server process. Its interpreter denies it files, network access, other programs, environment variables, credentials, and other sessions, but nothing sandboxes that interpreter. If this is acceptable, leave workflows on. If it isn't, turn them off.

**Do you need to limit what one task spends on model requests?** The defaults allow a run to start 1,000 agents and to last about a day. Keep the feature, and have clients set a session budget on every session whose agent has workflows.

**Is there background work you need to stop?** You can end runs without disabling the feature.

One more consideration affects timing. Once a first workflow run has happened, whether it succeeded or failed, server releases older than dynamic workflows can no longer start on your database. Returning to one of them means restoring a backup taken before that run and giving up every later change. If you want to keep that rollback path open, prevent the first run by disabling workflows in the settings file and applying the change:

```yaml
workflows:
  enabled: false
```